How should a case be logged when it passes three times and fails once? A developer tuning a Claude-powered real-estate listing writer runs every eval prompt four times, then squeezes the outcome into a single green or red cell. A case that always passes ends up looking identical to one that only usually does.

In the eval hill-climbing workflow (`/claude-api hillclimb`), these repeated runs are called reps, and they exist because model outputs vary between runs. Whenever more than one rep is chosen, the result for each case is recorded as "k of N reps passed" instead of one pass/fail verdict. His studio-apartment case becomes "3 of 4 reps passed", and his farmhouse case becomes "4 of 4 reps passed". He selects the rep count himself.